**Q: I'm new to administering Claude Code. I thought managed settings were always one document for the whole organization. Is that right, and would I see it anywhere if that changed?**

A single document is only one of the two options. An organization's Claude Code managed settings have a serving mode, which can be switched between a single organization-wide settings document and group-based profiles, where user groups are mapped to settings profiles.

A switch between the two is visible in the Claude Compliance API. Its activity feed records the change under the type `org_claude_code_managed_settings_mode_updated`, which you can request like this:

```
GET /v1/compliance/activities?activity_types[]=org_claude_code_managed_settings_mode_updated
```

The record includes an `actor` and names the serving mode both before and after the switch.